**Q: Did Anthropic give any concrete example of what its Japanese or Korean partners have actually built?**

It gave one when it announced the reseller program for the Claude Partner Network. According to Anthropic, one of the program's launch partners rebuilt a 20-year-old project management system for a construction company in seven months. Anthropic offered this case to illustrate its statement that partners in Japan and Korea had delivered some of the most sophisticated Claude deployments. The launch partners were the nine companies, five in Japan and four in Korea, with which Anthropic started the reseller program.